**Q: Fast mode finishes sooner, so it should be cheaper per request too, shouldn't it?**

No. Fast mode on the Claude API is billed at twice the standard token prices, so it saves nothing. What you get is speed: output tokens per second rise by up to 2.5x, and there is no quality cost.

Use it when quicker output is worth double the token price to you, and leave it out of a cost-cutting plan. Anthropic lists it last among the cost levers to try.

It also matters for cost tracking. When a response's `usage.speed` field is `"fast"`, price that request at the fast mode rates instead of the standard ones, or your per-task numbers will come out too low.